**Managed settings for Claude Code plugins**

Managed settings are how an organization sets plugin policy for the Claude Code command line. With them it can allowlist marketplaces, force-install plugins, and turn account sync on or off for the command line. They are separate from plugin availability in **Organization settings**, where Owners of Team and Enterprise organizations decide which plugins members can use in claude.ai and Cowork.